**Reviewing a Claude skill before enabling it**

A skill review is the check to make before enabling a Claude skill (a package of knowledge and workflows) from a less-trusted source, and that includes one shared by a colleague. Start by reading the contents of the bundled files to understand what the skill does. Pay particular attention to code dependencies and to bundled resources such as images or scripts. Look as well for instructions or code that tell Claude to connect to potentially untrusted external network sources.